**I copied `order_by=total_tokens` from my usage call into my cost call. Is that valid, and does the rest of the query carry over?**

The sort key needs to change, but the rest carries over. In the Usage and Cost Analytics API (beta), `GET /v1/organizations/analytics/cost` accepts the same filters, dimensions and time buckets as `GET /v1/organizations/analytics/usage`, so your `models[]`, `group_by[]` and `time_bucket_width` settings can stay as they are.

For ordering, the cost endpoint accepts `amount`, `list_amount` or `time`. `amount` is the default and ranks by cost after discounts and before credits, `list_amount` ranks by cost at list prices, and `time` orders rows by time bucket. `total_tokens` belongs to the usage endpoint's list of values.